A dog-walking app is splitting from its parent company and repointing its Terraform configuration at a fresh Claude organization. Wen has heard that the tooling catches leftovers from the old organization and intends to approve whatever plan appears.

The Anthropic Terraform provider does have such a stop. After `organization_id` and the credentials are switched to another organization, it can halt with `Resource belongs to another organization`. Wen shouldn't count on seeing that error every time. The run can also produce a plan that creates a resource again, and applying that plan leaves the original resource outside Terraform, where the configuration no longer manages it.

The safeguard is to read the output of `terraform plan` after the switch. Each resource marked for creation that already exists in the parent's organization is one whose original would be left unmanaged by the apply.